**Does `claude -p` wait for background subagents?**

Yes, up to a limit. When Claude has started background subagents or workflows in a non-interactive Claude Code run, the process stays open until each one finishes or until the cap on background work ends the wait. That cap is 10 minutes after Claude's most recent turn by default, and work stopped by it loses its partial results.

If your subagents or workflows routinely need longer, raise the cap with `CLAUDE_CODE_PRINT_BG_WAIT_CEILING_MS`, which takes milliseconds, or set it to `0` for no cap.